**I assumed a tax-transition tool like 55ip wouldn't be much use for old positions that have gone up a lot in value. Is that right?**

No, those positions are one of the cases the J.P. Morgan Asset Management (55ip) connector for Claude is suggested for. Its listing in the Claude marketplace recommends considering 55ip to address appreciated or legacy holdings. An advisor can assess how a portfolio with embedded gains, meaning gains already built up in the holdings, may transition toward a new investment strategy while managing potential tax consequences. The wording is about assessment: the connector helps evaluate how such a transition may go, and the 55ip MCP produces proposals without creating transactions. Only existing 55ip clients can use the capability.